**`403` on the Linked billing status check and unlink endpoint**

A `403` from `GET /v1/user_profiles/{id}` (the status check) or `POST /v1/user_profiles/{id}/unlink` (the unlink endpoint) concerns who is calling. These Linked billing calls in Claude Platform OAuth (beta) identify an app by its client ID in `oauth_app_id`. The status appears in two situations, identical for both calls. In the first, the caller isn't that app's operator service account. In the second, the caller is the right account but presents a token limited to one session.